Why did part two of a lesson plan come back declined when part one had a backup model ready? A curriculum generator for teachers writes long units, and many hit the output cap, so the app continues them with a follow-up request through Resumable Messages.

The backup is server-side fallback, a beta Messages API feature that reruns refused requests on another model when `fallbacks` and the `server-side-fallback-2026-07-01` beta are present. It doesn't cover these continuations. No fallback runs on a request that resumes after `max_tokens`, the cap on output length, and none runs on a request that resumes after the server timeout.

For the curriculum generator, each resumed request has no second model behind it. The code that continues a unit should check for a `stop_reason` of `refusal` and decide what the teacher sees, for example the finished portion with a note that the rest wasn't written.